The key indicators for using a large language model (LLM) such as Claude to summarize legal documents come to five:

1. A high volume of documents has to be reviewed efficiently and affordably.
2. Key metadata needs to be extracted automatically.
3. Summaries should be clear, concise, and standardized.
4. Summaries need precise citations.
5. The legal research process should be streamlined and expedited.

A team checks its situation against this list when deciding whether to build with Claude.